**Our MCP client ships a draft-07 validator and runs every schema through it. That's enough, isn't it?**

It isn't. SEP-1613, the Model Context Protocol (MCP) proposal created on 2025-10-06, says clients MUST support at least JSON Schema 2020-12, so a client limited to draft-07 misses the minimum.

Clients also MUST validate schemas according to the declared or default dialect. The dialect is the JSON Schema version that a schema uses: the one named in its `$schema` field or, without that field, 2020-12. Running an unlabeled schema through draft-07 rules therefore applies the wrong version, which is the kind of client and server mismatch that caused validation failures before the proposal. For authoritative requirements today, consult the current MCP specification, because SEP-1613 is preserved as a historical record.